**The `--skip-gate` flag in `/demand-draft`**

`--skip-gate` is an argument of the `/demand-draft` skill in the litigation-legal plugin of Anthropic's claude-for-legal repository:

```
argument-hint: "[slug] [--skip-gate] [--version=N]"
```

The gate is a pre-draft check that covers privilege, admission risk, accord-and-satisfaction, FRE 408 posture, waiver, tone and factual accuracy. The skill lists bypassing this gate among the things it does not do. Even when it runs with `--skip-gate`, it tells Claude to note in the draft file that the gate was skipped and why.